A maintainer of the Anthropic SDK for Go keeps seeing the same mistake in hand-written pull requests and wants reviewers to catch it every time. She opens `REVIEW.md` in the GitHub repository anthropics/anthropic-sdk-go and has to decide where her new rule belongs.

`REVIEW.md` holds the repository's review instructions. It lists the issues to report as "Important", alongside functional bugs, and the issues not to report at all. Most of the file is not edited by hand: a generator writes everything except the part headed "This repository's own rules". That part is where rules for reviewing the repository's hand-written code go, so her rule belongs there. If she wanted to change wording anywhere else in the file, the change would belong in the generator rather than in `REVIEW.md` itself.